**Review of a proposed rollout plan for Claude Desktop Code sessions**

*The proposal.* A platform team wants long Code sessions in Claude Desktop to run without interruptions on its macOS devices. The plan keeps `blockReadsOutsideWorkingDirectories` on, tells users to work in bypass permissions mode, and states that this will eliminate approval prompts. As a fallback, it suggests adding `sandbox.autoAllowBashIfSandboxed` to the Claude Code managed settings.

*Comment 1: the claim about bypass permissions mode is too strong.* The plan leaves Claude Code's `sandbox.autoAllowBashIfSandboxed` off while `blockReadsOutsideWorkingDirectories`, the key that restricts reads outside the session's working directories, stays on. In that state, any sandboxed shell command that reads outside those directories can pause for approval, bypass permissions mode or not. If Claude runs a command that reads a file in a sibling folder under the user's home, the session may wait for a person. Please reword the plan to say that prompts can still occur for such reads.

*Comment 2: the fallback needs a check first.* Claude Code managed settings are a valid place for an administrator to set `sandbox.autoAllowBashIfSandboxed`, and doing so cuts prompts for sandboxed commands. Those managed settings can also replace the sandbox that Claude Desktop supplies from `allowedEgressHosts` and `allowedWorkspaceFolders`. Before this key ships, the plan should include a step that reviews how the managed settings interact with Claude Desktop's own policy.

*Verdict.* Changes requested on both points.